A customer stuck on a multi-step insurance application can let a support agent see the form without exposing SSN or medical information, in a scenario from the Zoom plugin's customer support co-browsing guide (anthropics/knowledge-work-plugins). The link between them is a code: a help button produces and shows a PIN, the customer passes it to support, and the agent types it in to view the form and mark fields with annotations. This is the guide's PIN-based flow for Zoom Cobrowse form assistance.